**When the beta and generally available telemetry APIs matched in PHP**

PHP code that relied on deprecated fields of a beta telemetry resource lost those fields on 2026-12-16, and its requests stopped carrying a beta value by default. From then on the beta resource had the same fields as the generally available API. These changes shipped in version 1.22.0 of the Anthropic PHP SDK, the release that also added non-beta support for the feature involved, telemetry destinations.